`data/ca.crt` and `data/tls.crt` are the stored certificate authority (CA) and stored server certificate of a Docker Compose MCP tunnel install in Claude Enterprise. When switching to a CA that setup added, run the following OpenSSL 3 command from the deployment directory on the first host to check that the first signed the second, and continue only on `OK`. Research preview tunnels require release 3.0.0 or later.

```bash
sudo openssl verify -no-CApath -no-CAstore -CAfile data/ca.crt data/tls.crt
```